**`"zoom": {"enabled": false}` together with a cache breakpoint**

Setting `enabled` to `false` for `zoom` withholds that member from Claude's computer use toolset. `zoom` is the action that captures one screen region at full resolution, and it is on by default. The same `tools` entry can carry `cache_control` to place a prompt caching breakpoint at the toolset definition. This declaration does both, for an environment with no zoom implementation:

```json
{
  "type": "computer_toolset_20260801",
  "configs": {
    "zoom": { "enabled": false }
  },
  "cache_control": { "type": "ephemeral" }
}
```